Ceiling rollback is an open point in the openshell-policy quickstart of Anthropic's claude-quickstarts repository. A ceiling is a file, written and signed by a person, that states the most network access one kind of agent may ever hold. Its signature carries no serial and no date. An older signed ceiling that is put back in place together with its signature therefore still verifies. The architecture document gives two remedies: keep `policy/` where the agentpolicy account cannot write ceilings, or add a serial that verifiers compare with the ledger.